# Worked example: which `env` values reach a Claude Code session

An organization on Claude for Enterprise runs Claude Code v2.1.223 or later with two managed sources. Server-managed settings, fetched from Anthropic's servers, are the selected source, meaning the one that Claude Code reads most keys from. An MDM policy on each laptop is the endpoint-managed source.

| Entry | Server-managed | MDM policy |
| :- | :- | :- |
| `HTTPS_PROXY` | unset | set |
| `NODE_EXTRA_CA_CERTS` | set | set |
| `OTEL_LOGS_EXPORTER` | set | unset |
| An `OTEL_EXPORTER_OTLP_*` key | unset | set |

**`HTTPS_PROXY`.** The managed `env` block merges per key, and the server leaves this variable unset, so the MDM value applies.

**`NODE_EXTRA_CA_CERTS`.** At startup, Claude Code withholds cached server values for proxies, certificate authorities, endpoints and credentials until the server confirms the payload, so that they can't redirect, intercept or re-authenticate the settings fetch. Only the server-fetched cache is treated this way. MDM and `managed-settings.json` values are unaffected, so the MDM entry applies while the server value is withheld.

**The telemetry rows.** These don't merge. `OTEL_EXPORTER_OTLP_*`, `OTEL_LOG_*`, `OTEL_LOGS_EXPORTER`, `ENABLE_BETA_TRACING_DETAILED` and `BETA_TRACING_ENDPOINT` form one unit that follows the highest source setting any of them. Because the server sets `OTEL_LOGS_EXPORTER`, the unit is the server's and the MDM exporter key is dropped. An endpoint from one source can't pair with credentials from another.

**A variation.** Suppose the server sets no telemetry variables and the MDM policy adds the `otelHeadersHelper` credential key. Delivering that key claims the unit, but a source with the key supplies telemetry variables only when it is selected. The MDM policy isn't selected, so it contributes none of them, and any lower-ranked source is blocked from filling them in.